**Sent one test message with console tracing on and only a single span printed. Is something missing?**

One span is the expected output. With an OpenTelemetry tracer provider registered that prints to the console, a single Anthropic SDK call like this Python one produces one span, named `anthropic.messages.create`:

```python
message = client.messages.create(
    model="claude-opus-5-6",
    max_tokens=1024,
    messages=[{"role": "user", "content": "Name three rivers."}],
)
```

Seeing that name tells you the SDK found your provider. The console exporter is a preview tool, meant for looking at spans while no observability platform is hooked up. When you want the spans in your platform, take the console exporter out and put in an OTLP exporter that points to the platform. The `messages.create` call itself doesn't change.